A partner at a small firm that represents injured clients is weighing a new software vendor and wants to know whether other firms like hers have already committed to it. The vendor is Eve Legal, known as Eve, an AI-native platform for plaintiff-side law firms, meaning firms that act for the person bringing the claim. Eve is a North American startup in the legal industry, and it builds on the Claude Platform. Anthropic's customer case study on the company gives the adoption figures she is after. Roughly two years after launch, over 1,700 firms ran on Eve, and 500 of them had been added in the quarter of the case study alone. Those counts describe that moment, so she should read them as a dated snapshot of how fast the customer base was growing.